Authorship of a tool's schema and responsibility for running the tool are separate matters in Claude API tool use. The developer writes some schemas, such as one for a custom weather lookup, and Anthropic defines others, such as those of `text_editor` and `bash`. In both of these cases the calls that Claude returns are executed by the developer's own application, not on Anthropic's infrastructure. All tools that work this way, whichever party defined the schema, are called client tools.